No generative media model is used to render the cards, and the rendering is done locally: that is how MegaScenes characterizes the method behind its tool for converting text cards into a finished MP4 with animated titles. The claim is the developer's own and appears in the Claude marketplace listing for the tool, a plugin called Video Generator.